Which occupations use AI the most? What kinds of tasks do teachers use Claude for? Both are sample questions that Anthropic offers for exploring its data on how AI is actually being used in the economy. A user can ask them in plain language inside Claude by means of the Anthropic Economic Index connector, which is found in claude.ai.